**I learn best from an outline before the code. What are the stages of a first Claude call with the Anthropic Java SDK, start to finish?**

There are four stages:

1. Create the client with `AnthropicOkHttpClient.fromEnv()`, which reads configuration from system properties or environment variables such as `ANTHROPIC_API_KEY`.
2. Build a `MessageCreateParams` object describing the request.
3. Send it with `client.messages().create(params)`, which returns a `Message`.
4. Loop over `message.content()` and read the text from the content blocks.

In code, each stage is one statement:

```java
AnthropicClient client = AnthropicOkHttpClient.fromEnv();

MessageCreateParams params = MessageCreateParams.builder()
    .maxTokens(1024L)
    .addUserMessage("Name three JVM languages.")
    .model(Model.CLAUDE_OPUS_5_6)
    .build();

Message message = client.messages().create(params);

message.content().forEach(contentBlock ->
    contentBlock.text().ifPresent(textBlock -> IO.println(textBlock.text())));
```

`IO.println` follows the JDK 25 style of Anthropic's examples. On an earlier JDK, use `System.out.println` in its place.